The key that a geological survey firm uses for inviting staff to Claude works fine, so a developer plans to reuse it for a new job: mirroring field crews as teams whenever a survey starts, is retitled or ends. That key holds only `write:members`, which is the wrong scope.

Crews map to groups in Claude Enterprise (claude.ai), and the Admin API gives groups their own scopes. An Enterprise Admin API key needs `write:rbac_groups` for these requests:

- Create: `POST /v1/organizations/rbac_groups`
- Rename: `POST /v1/organizations/rbac_groups/{rbac_group_id}`
- Delete: `DELETE /v1/organizations/rbac_groups/{rbac_group_id}`

Checking what already exists uses `GET` on the same paths with `read:rbac_groups`, and it also shows the custom roles attached to each group. Those attachments are read-only in the API and are changed in claude.ai organization settings.